The RACI Matrix in the standard operating procedure (SOP) template of `/process-doc`, a skill in Anthropic's Operations plugin, gives each process step its own row with four roles. Responsible is who does the step, Accountable is who owns it, Consulted is who to ask, and Informed is who to tell.

```markdown
### RACI Matrix
| Step | Responsible | Accountable | Consulted | Informed |
|---|---|---|---|---|
| [Step] | [Who does it] | [Who owns it] | [Who to ask] | [Who to tell] |
```